Code Mode, an experimental Claude Code feature in which Claude writes JavaScript to make tool calls, works with a Claude subscription, a Console account, or a cloud provider such as Amazon Bedrock, Google Cloud's Agent Platform, or Microsoft Foundry. A cloud provider requires Claude Code v2.1.331 or later, and an Enterprise Admin Console sign-in narrows the choice to Agent Platform or Amazon Bedrock without the Mantle endpoint. Code Mode can't be used through a gateway, with Claude for Government, or in an organization that uses the HIPAA configuration.